**Q: Webflow plugin for Claude: what does it cover, start to finish?**

It covers five kinds of work, all driven from a prompt: designing pages, managing CMS (content management system) content, adding motion, analyzing traffic and launching the whole site. One condition applies across all five. Everything happens inside the permissions that your Webflow workspace already has, so the agent operates within the access that the workspace has defined. Webflow itself is a visual platform for building and running professional websites, and the plugin reaches it through Webflow MCP, the connection that links Claude directly to Webflow.